Viktor asked for a steady 40 calls per second while clients kept reconnecting to his MCP server. The calls arrived unevenly in his server logs, and fewer were sent than he expected.

The cause lies in how the MCP Inspector paces session churn. With `--load-churn`, each worker connects to an HTTP or SSE server, makes its calls, disconnects and starts over. `--load-rate` sets a grid of evenly spaced start slots, and under churn it paces a session's turn, connect included:

```bash
mcp-inspector --cli https://example.com/mcp --method tools/call --tool-name search \
  --tool-arg query=mcp --load --load-concurrency 20 --load-duration 30 \
  --load-rate 40 --load-churn
```

A slow handshake therefore shifts calls off the even grid, and slots lost to failed or late connects show as `droppedSlots` in the summary. Viktor can read that count next to `failed` and `connectMs` in the `churn` block to see whether connecting explains the shortfall.